After a code-generation update to `anthropic-sdk-typescript`, Rafael's lint run stops compiling on a check about streamed message fields. He didn't edit that file and wants to know why the check exists.

It guards the stream accumulators, which assemble a streamed response into a `Message`. According to the repository's CLAUDE.md file, the accumulators copy the `message_delta` fields by hand, and a missed field is dropped quietly. That list therefore needs a tripwire test. A tripwire stops compiling when the spec changes the generated type without the hand-written list, and `tsc` enforces it through the lint script, not the test runner:

```sh
./scripts/lint
```

The file gives the order of work when codegen adds a field. Rafael handles the new field for stable and for beta, and then he updates the tripwire.